**After `content_block_start`, the next event is always a delta, right?** *My Claude Messages API parser reads ahead one event on that assumption, and today it crashed on a missing `delta` key.*

No. A `ping` event can land in exactly that slot, as in this excerpt from a streamed response:

```sse
event: content_block_start
data: {"type": "content_block_start", "index": 0, "content_block": {"type": "text", "text": ""}}

event: ping
data: {"type": "ping"}

event: content_block_delta
data: {"type": "content_block_delta", "index": 0, "delta": {"type": "text_delta", "text": "Hello"}}
```

Pings have no fixed count or position. A stream might include any number of them, dispersed throughout the response, and their data holds only the `type` field. Check each event's `type` before you read other fields, and don't infer an event's kind from the one before it.